# Commit history: fixing 400s in a Compliance API wrapper

These commit messages record how a small wrapper around the Claude Compliance API was brought in line with the server's validation. Every error quoted is a 400 `invalid_request_error`.

**Serialize range filters with a dot**

The query encoder turned nested keys into brackets, which produced `Unknown query parameter: 'created_at[gte]'. Did you mean 'created_at.gte'?` The encoder now emits `created_at.gte`. Calls to the Safety Cases API keep the old encoder, because its range filters really are bracketed, as in `updated_at[gte]`.

**Stop sharing one `limit` across endpoints**

A global page size triggered `limit: Input should be less than or equal to 1000`. The figure in that message is the maximum of the endpoint that answered, and each list endpoint has its own range, so the setting is now per endpoint.

**Format dates before sending**

A human-readable label reached the query string and failed with `created_at.gte: Input should be a valid datetime or date, invalid character in year`. The same check covers `updated_at.*` filters.

**Surface the element position in array errors**

Value errors begin with the parameter name and end with the failed constraint. For arrays, a position sits between them: `activity_types[].0: Input is not one of the permitted values.` Logs now print the unsupported activity type found at that position.

**Remove the cursor builder**

A helper composed `after_id` from stored object IDs. The Activity Feed responded with `Invalid activity_id format: 'activity_invalid123'`, which appears when a value is neither a cursor the API issued nor a well-formed activity ID. Chat and chat message endpoints reported `Invalid pagination cursor for 'after_id'`. Cursors are opaque, so the wrapper now copies `first_id` or `last_id` from the previous page.